Even a one-line reply fails on some self-hosted Claude Managed Agents servers that have streaming on, and so does every other turn. One explanation is a model gateway that rejects streamed calls. If the gateway can be changed to accept them, streaming can stay on. Otherwise the workaround is to stop streaming, a procedure that ends with `inference.gateway.streaming` set to `false` under the `gateway` provider.